"Can you put together some slides on the warehouse move?" That one line from her director is all an operations analyst has. She does not yet know who will watch, what the talk should achieve or how much it should cover. The step she needs comes before any slide design. In the Presentations & Slides Design - Automations.app plugin, listed in the Claude marketplace, the presentation-brief skill handles it. The listing says that presentation-brief turns a rough presentation request into a decision-ready brief. That brief covers six things: audience, purpose, context, deck type, output format and scope. Her open questions about viewers, aim and coverage correspond to audience, purpose and scope. The skill is one of the plugin's 23 presentation design skills, and the plugin is available through "Add to Claude" on its marketplace page.